**Newbie here. A colleague called our login provider a "shared issuer" and said it affects our self-hosted Claude Managed Agents upgrade. What does that mean?**

It means the identity provider uses a single `issuer_url` for every one of its customers, as Google and GitHub Actions do. Someone with no connection to your organization can obtain a perfectly valid token from it, and the only thing keeping that person out of your server is your set of `roles` entries.

For an upgrade from 0.17.0 or earlier, edit that provider's issuer entry so it follows the rules for providers that other organizations share. The new release refuses to start on some unsafe entries, but it doesn't detect every one of them.